**We run Terraform from a pipeline, with nobody sitting at a keyboard. How should the Anthropic provider authenticate there?**

Use a workload identity federation profile with the `org:admin` scope. That is what the README of the Anthropic Terraform provider says to use in a pipeline. Since this is a profile, make sure `ANTHROPIC_API_KEY` and `ANTHROPIC_AUTH_TOKEN` are unset in the pipeline's environment, because the provider uses those variables first.

The README lists two other routes for different situations. Logging in with the `ant` CLI is for work at a terminal, and setting `ANTHROPIC_API_KEY` to an Admin API key is for people who can use neither of the other options.